**We're building a UI that logs each file action Claude takes in the code execution tool, ideally with diffs. Does the response give us enough to render that?**

Yes. The `text_editor_code_execution` sub-tool, which views, creates and edits files, returns a different result type for each operation.

An edit returns `text_editor_code_execution_str_replace_result` with `old_start`, `old_lines`, `new_start`, `new_lines` and `lines`. The `lines` field is already in diff format:

```json
{
  "type": "text_editor_code_execution_str_replace_result",
  "old_start": 3,
  "old_lines": 1,
  "new_start": 3,
  "new_lines": 1,
  "lines": ["-  \"debug\": true", "+  \"debug\": false"]
}
```

A create returns `text_editor_code_execution_create_result`, whose `is_file_update` field tells you whether the file already existed. A view returns `text_editor_code_execution_view_result` with `file_type`, `content`, `num_lines`, `start_line` and `total_lines`.